**`ANTHROPIC_AWS_WORKSPACE_ID` and the missing-workspace error**

`ANTHROPIC_AWS_WORKSPACE_ID` tells Claude Code which workspace to use on Claude Platform on AWS, the Anthropic-operated Claude API with AWS authentication. Every request to that platform must include the workspace ID, and your AWS credentials do not imply it. If the variable is unset or empty, that is the likely reason requests fail with a missing-workspace error. Find the ID in your Claude Platform on AWS setup and export it, in place of the example value, before starting Claude Code:

```bash
export ANTHROPIC_AWS_WORKSPACE_ID=wrkspc_01ABCDEFGHIJKLMN
```